Backslashes in a regex behave differently depending on whether YAML quotes surround the value. Inside a double-quoted string (`"pattern"`), each one has to be written twice, turning `\s` into `\\s`. An unquoted value like `pattern: \s` needs no change and works as-is. Because quoting causes these escaping issues, unquoted patterns are the recommendation for hookify rule frontmatter, as given by the hookify plugin's writing-hookify-rules skill in the anthropics/claude-plugins-official repository.